PreToolUse, the Claude Code hook that runs a user's script after Claude selects a tool and before the tool executes, has four suggested uses in Anthropic's December 11, 2025 hooks article. It can block dangerous Bash commands like `rm -rf` or force pushes. It can auto-approve safe, repetitive operations to reduce prompt fatigue. It can validate file paths before writes to prevent accidental overwrites. It can also modify tool inputs to inject project-specific defaults.